**Worked example: an eight-meeting week**

Suppose that a rep has eight meetings next week and asks Claude for a brief through the weekly-prep-brief skill, which is part of the partner-built Common Room plugin in Anthropic's knowledge-work-plugins repository. The skill's briefing guide shapes the work as follows.

Eight meetings reaches the guide's threshold of 7 or more in a week, so Claude asks whether the rep wants full research prioritized for specific accounts or abbreviated prep for all. The default is full research for strategic accounts.

Two of the meetings are with Company A, a strategic account (large, with high ARR). Full depth for that account type covers the account and all attendees. Because both meetings are with one company, Claude researches the account a single time, shares the result across the two meetings, and distinguishes them by attendees and objectives.

The research turns up several situations that the guide tells Claude to flag prominently at the top of the brief:

- Company B's trial ends in five days, inside the 7-day window for expiring trials.
- Company C renews in three weeks, inside the 30-day window for renewals, and shows churn risk signals.
- Company D has an open critical support ticket. An unresolved escalation would be flagged in the same way.
- An executive stakeholder is attending one Company A meeting. A new champion attending would also qualify.
- Company E shows expansion signals worth raising in the call.
- Company F's champion recently changed jobs.
- Company G shows competitive signals in the account.

All seven items appear in the week overview at the top of the rep's brief.